**Q: First MCP App here. What sizes can I use for non-heading text in Claude, and is the line spacing the same for all of them?**

There are four text size tokens, and the line spacing differs for the largest. These tokens are CSS custom properties that an MCP App automatically receives from the host client. `font-text-xs-size` is 12px, `font-text-sm-size` is 14px, `font-text-md-size` is 16px, and `font-text-lg-size` is 20px. Each has a matching line-height token, such as `font-text-md-line-height`. The value is 1.4 for xs, sm, and md, and it tightens to 1.25 for lg. Pair each size with its own line height:

```css
.lead {
  font-size: var(--font-text-lg-size);
  line-height: var(--font-text-lg-line-height);
}
```